**Q: My Claude add-in in Outlook already works, but my admin wants me to sign in to our new organization. Can I log out without losing anything?**

No, you will lose some data. Logging out of Claude for Microsoft 365 permanently deletes your saved Outlook conversations, your writing style, and what Claude has learned about your writing. It's still the required first step when your add-in is already connected and you're moving to an organization managed from the Enterprise Admin Console. This applies to the add-in in Excel, PowerPoint, Word, and Outlook. Open the add-in, open the "More options" menu, and select "Logout". If you're asked, select "Sign out" as well. After that you can select "Log in" and sign in to the organization your admin named.